When a climbing gym stripped an old route from the wall, its note was deleted from the shared set of route notes. Minutes later the note was back, with a new line about a loose hold.

The gym's route-setting agent runs in a Claude Managed Agents self-hosted sandbox (beta), with the notes attached as a memory store with `access: "read_write"`. The agent had added that line to its local file after the previous sync. A deletion counts as a change, so the memory had changed on both sides, which is a conflict. For the combination of deleted in the store and changed in the sandbox, the worker creates the memory again from the file at its next sync. The deletion in the store is undone. After deleting a memory that running sessions may be editing, check later that it is still gone.